Say a platform holding the bucket spots a first new object under `safeguards-data/slab/` at 2:00 p.m., after sending test requests for its first Enterprise Frontier Safeguards (EFS) customer. Real Claude API traffic can start at 2:10 p.m., since the wait is 10 minutes from that first object. A new object under `slab/` would count the same way. This check is how the platform verifies its EFS setup, and it has to happen before the first customer's real requests are sent.